A Primary Owner in Claude for Education can remove a user's access to the Claude for Education account if necessary. The Primary Owner is designated by the university's organization and manages user accounts and their associated data, and ending someone's access is one of the powers that comes with the role.